A person who is new to QuickBooks can still get started from Claude: they create their company during setup and then connect their bank. Categorization and analysis of their transactions begin right away after that, the claude.com listing says. This onboarding route is part of the Intuit QuickBooks Plugin in the Claude marketplace.